The maintenance script for a fitness-coaching app has three steps: generate fresh material for the company's encryption key, open a ticket to tell Claude about the change, and switch off the older versions. Only the first step belongs there.

Under customer-managed encryption keys (CMEK), the key lives in the company's own key management service (KMS), and Claude keeps a record pointing to it. Rotating the key material within the same key happens in the KMS, on whatever schedule the company picks, and needs no action in Claude, so the ticket step can go.

The third step should go too, because earlier key versions should be kept enabled. This applies to rotation within the same key only. A workspace or organization can't switch to a different key, so creating a new key is no substitute for rotating the existing one.